A company that wants its people to sign in to Claude through its Microsoft identity system can do so if it holds a Claude Team plan, a Claude Enterprise plan, or a Console organization that has a parent organization. A Console organization without a parent does not meet the prerequisites. The feature is single sign-on (SSO) with Microsoft Entra ID as the identity provider; Entra ID is the product that was previously named Azure Active Directory.